**`/mnt/memory/user-preferences`: a directory the worker owns**

`/mnt/memory/user-preferences` is an example of a memory store's `mount_path` (`mountPath` in Java and PHP, `MountPath` in C# and Go). On a Claude Managed Agents self-hosted host (beta), the worker creates this directory when it claims a session and removes it when it finishes with that session. Don't create it yourself. Anything already at the path, an empty directory included, makes the worker fail the work item.